A developer diffs two adjacent Claude API payloads, consults cache diagnostics, and finds no cause, yet each request still writes nearly the whole conversation to the prompt cache. The model and its settings deserve a check. If thinking is turned on and the Claude model is one that removes thinking blocks from earlier turns, the cache is being invalidated on the server side. That stripping of prior-turn thinking blocks is beyond what either tool can localize.